A conference app reads scanned business cards into contact records. With the phone field mandatory, cards without a number sometimes got an invented one. The developer made the field optional, and then numbers that were plainly printed on cards went missing.

Both outcomes are known cases with structured outputs on the Claude API. If a property is required and the input has no value for it, the value might be made up. If a property is optional, it might be skipped even when the input does contain a value.

The fix combines two settings: keep the property required, and allow `null` if the input might lack a value. For the card reader, `phone` stays in the schema's `required` list and also accepts `null`. The key is then required on each record, and a card with no number has a valid way to say so.